Tomás builds a mobile app partly in the terminal and partly in Claude Desktop. His terminal transcripts disappear after about a month, yet sessions from the desktop app's Code tab go back much further, and he'd like to trim them to save space.

This difference is the default in Claude Code. It keeps transcripts of sessions you started or last continued in Claude Desktop's Code tab at any age, while ordinary transcripts are deleted after `cleanupPeriodDays` (30 days by default). To give Code tab transcripts an age limit, Tomás uses the `desktopSessionCleanupPeriodDays` setting. It has a version requirement, so he should check that first.

An organization's configuration can override this. Claude Code ignores any limit and deletes Code tab transcripts after `cleanupPeriodDays` when that configuration requires it, for example when `cleanupPeriodDays` from managed settings is in effect, or when the HIPAA configuration applies to the sessions.